When a Claude for Government tenant administrator opens the organization admin portal for one of the tenant's organizations and edits something, the edit applies to that organization. Acting as the organization does not hide who did the work. The administrator appears as the actor, under their own identity, in the audit trail that records the change.